**Preparing a Hindi message for a regional audience**

Hindi text sent to Claude gives optimal results when written in its own script, not spelled out in Latin letters. If the message is meant for readers in a particular region, translation alone may also fall short, because communicating effectively often takes cultural and regional awareness. These two recommendations appear among Claude Platform's multilingual best practices as "use native scripts" and "consider cultural context."